An observability engineer at an insurance software vendor runs Cowork on a third-party deployment. His team investigates problems by following traces, but Cowork's log events sit apart, and he has been lining them up by time of day.

On third-party deployments, Cowork offers the `otlpTracesEnabled` setting, which is in beta. Enabling it turns on OpenTelemetry trace export in addition to the events that Cowork already sends.

With the setting enabled, events emitted while a prompt is processed also carry `trace_id` and `span_id`. These two values link each such event to the session's trace spans, which gives end-to-end correlation in the observability backend. The engineer can match events to spans by identifier instead of by clock. The `prompt.id` attribute still groups all events produced by a single user prompt.